# Planning a Model Change: Web Fetch Support Versus Dynamic Filtering Support

A developer calls the Messages API with `claude-haiku-4-5-20251001` and the web fetch tool, and long pages are consuming many tokens. Two separate questions govern the fix.

**Which models can fetch at all?** Twenty can. Eight are numbered in the 4 series or carry the preview label or the Haiku name: `claude-opus-4-5-20251101`, `claude-haiku-4-5-20251001`, `claude-opus-4-6`, `claude-sonnet-4-6`, `claude-opus-4-7`, `claude-opus-4-8`, `claude-mythos-preview` and `claude-haiku-5-5`. The other twelve are `claude-sonnet-5`, `claude-sonnet-5-5`, `claude-sonnet-5-6`, `claude-opus-5`, `claude-opus-5-5`, `claude-opus-5-6`, `claude-fable-5`, `claude-fable-5-1`, `claude-fable-5-2`, `claude-mythos-5`, `claude-mythos-5-1` and `claude-mythos-5-2`.

**Which models can filter?** Dynamic filtering has Claude write and run code that strips fetched content down to the relevant parts before it enters the context window, saving tokens while maintaining response quality. It requires a Claude 4.6 or later model, or Claude Mythos Preview. The developer's 4.5 model is outside that range, so the fix is a newer model together with a tool version that filters, as in these Python arguments:

```python
model="claude-opus-5-6",
tools=[{"type": "web_fetch_20260318", "name": "web_fetch"}],
```

**What the change does to data retention eligibility.** Web fetch qualifies for Zero Data Retention (ZDR), though restrictions apply to Covered Models. `web_fetch_20260209` and later versions do not qualify for Legacy ZDR or EFS ZDR by default, and dynamic filtering is the reason. The filtering can be switched off on the tool:

```python
tools=[{"type": "web_fetch_20260318", "name": "web_fetch", "allowed_callers": ["direct"]}],
```

Doing so gives up the token savings from filtering. Separately, fetched web content is returned in the API response, and the publishers of fetched sites might retain URLs and request metadata under their own policies.